The `write:members` scope on an Enterprise Admin API key authorizes `POST` and `DELETE` requests to the member and invite endpoints of the Claude Admin API for a Claude Enterprise (claude.ai) organization. Its read-side counterpart, `read:members`, is the scope for `GET` requests to those endpoints, and the custom-role endpoints accept it too. One case needs more: assigning the `managed` role, whose permissions come from the custom roles attached to a member's groups, requires `write:rbac_groups` in addition to `write:members`.